# Design note: why MCP SEP-2322 asks again instead of failing

In MCP SEP-2322 (Multi Round-Trip Requests, a Final proposal created 2026-02-03 and kept as a historical record, with the current specification authoritative), a server lists what it needs from the client in `inputRequests`, and the client supplies answers in an `inputResponses` object. Well-formed answers can differ from the questions in two ways, and the design tolerates both.

**Too much.** A client may include parameters that nobody asked for. The server SHOULD regard them as optional and SHOULD ignore unexpected content that it neither recognizes nor needs.

**Too little.** A client may skip some of the requested information. If the server cannot process the request without it, the server SHOULD send a new `InputRequiredResult`, a result that asks for input, so the question is posed once more.

**The alternative considered.** A dedicated application-level error code for missing input was discussed. The objection was that an error might not give the client enough information to recover in all scenarios. Repeating the request reuses a mechanism that already exists and always leaves the client a path forward.

**The cost accepted.** A malicious client could send wrong `inputResponses` on purpose, making the server request the same information repeatedly and generating load. The authors judged that this workflow does not introduce the concern, because malformed requests already let hostile clients create load. Server implementors can defend themselves with standard techniques such as rate limiting and throttling.